**Statistical traps and warning signs in the `/validate-data` skill**

The `/validate-data` skill belongs to the Data Analyst plugin in Anthropic's knowledge-work-plugins GitHub repository. It reviews an analysis for accuracy, methodology and bias before the work reaches stakeholders. Two of its lists look for trouble from different directions: one covers faults in reasoning, and the other covers suspicious output.

The reasoning list, headed "Other Statistical Traps," has seven entries. Simpson's paradox is a trend that reverses when data is aggregated versus segmented. Look-ahead bias is the use of future information to explain past events. Outliers can affect an average disproportionately, and here the skill asks whether medians should be used instead. The remaining four traps are correlation presented as causation without supporting evidence, small sample sizes that lead to unreliable conclusions, multiple testing or cherry-picking of significant results, and time ranges cherry-picked to favor a particular narrative.

The output list names five red flags that warrant investigation. The first is any metric that changed by more than 50% period-over-period without an obvious cause. The other four come with a stated reason. Counts or sums that are exact round numbers suggest a filter or default value issue. Rates sitting exactly at 0% or 100% may indicate incomplete data. Identical values across time periods or segments suggest that the query is ignoring a dimension. Results that perfectly confirm the hypothesis also need a second look because, in the skill's words, "reality is usually messier."